`cash-flow-snapshot` is the skill that Claude runs immediately after the bookkeeping ledger connects in the happy-path sequence of smb-onboard, the setup skill of Anthropic's Small Business plugin. The business interview has not begun at that point. Claude next connects a second tool, a mail service of the owner's choosing, and only then starts the interview. The example transcript follows a made-up owner who connects Xero, sees her last 30 days of cash flow, and then connects Gmail.